**`allowCrossMarketplaceDependenciesOn` in a Claude Code `marketplace.json`**

`allowCrossMarketplaceDependenciesOn` is an optional top-level field in `marketplace.json`, the file that defines a Claude Code plugin marketplace. Its value is an array of strings, and each string is the name of a marketplace whose plugins may be installed as dependencies. A dependency is a plugin that must be enabled for another plugin to work. The field takes marketplace names, not plugin names.

```json
"allowCrossMarketplaceDependenciesOn": ["shared-tools"]
```